**Q: Some sections of the FDA-Clinical-Protocol-Template.md file (anthropics/healthcare) don't apply to my device study. Can I drop them and rearrange what's left?**

The template says to do neither. FDA-Clinical-Protocol-Template.md, which comes with the clinical-trial-protocol skill for Claude Code, states that it is important to incorporate all of its sections into your protocol and to keep them in the same order as the template. When a particular section has no bearing on your trial, you still include it and indicate that it is not applicable. For your device study, that means each irrelevant section stays in its original position with a note saying it does not apply.